**Admin here. Which Claude Code managed settings control plugin suggestions from our own marketplaces, and loading claude.ai connectors when we already ship `managed-mcp.json`?**

Those are two settings from two releases. For suggestions, Claude Code 2.1.152 added `pluginSuggestionMarketplaces`, a managed setting with which admins allowlist the org marketplaces whose plugins may be suggested through context-aware tips.

For connectors, Claude Code 2.1.149 added `allowAllClaudeAiMcps`, an Enterprise managed setting. It loads claude.ai cloud MCP connectors alongside `managed-mcp.json`.